**What is `report_findings` for in Anthropic's multiagent orchestration example?**

*New to agents, and I don't see why a subagent needs a tool just to answer.*

It controls the format of the answer. In the orchestration mode example for the Claude API, the main agent splits a task into subtasks through its Workflow tool and runs them as parallel subagents. Those subagents are given a `report_findings` tool so that their results come back as structured JSON instead of prose. If you build your own orchestration mode and want subagent output as data rather than free text, this is the pattern the example uses: hand each subagent a reporting tool and collect what it submits through that tool.